After the Claude API rejects a request with a non-success status, Go code can still inspect what happened: the status code, the HTTP request, the HTTP response and the JSON error body are all available. So is the request ID from the response headers, which helps Anthropic support troubleshoot the call. The Anthropic Go SDK packages these, including the `StatusCode` and `RequestID` fields, in the error it returns, whose type is `*anthropic.Error`.

```go
_, err := client.Messages.New(context.TODO(), anthropic.MessageNewParams{
	MaxTokens: 1024,
	Messages: []anthropic.MessageParam{
		anthropic.NewUserMessage(anthropic.NewTextBlock("hello")),
	},
	Model: anthropic.ModelClaudeOpus5_6,
})
var apierr *anthropic.Error
if errors.As(err, &apierr) {
	println("Request ID:", apierr.RequestID)
}
```